A museum's audio-guide team has an agent writing exhibit descriptions. Its stream reports `model_request_failed_error`, and searching the error text turns up no place or region, so the developer rules out last week's change to workspace location settings.

That conclusion is unsafe. In a Claude Managed Agents session with async tools (beta, header `managed-agents-2026-04-01`), this error type can mean that the workspace doesn't allow the session's inference geography, and the error's message doesn't name the geography. Other failed model requests share the type, so the event alone doesn't settle the cause.

The developer should check whether the workspace still allows the session's inference geography. If it doesn't, the fix has two parts: allow the geography again, and then send the session a message.